Noor's progress view pairs each helper agent's replies with its task status. It works until a helper is picked up again later, and then the replies and the status updates stop lining up.

Her code joins a message's `parent_tool_use_id` to a task event's `tool_use_id`. In the TypeScript Agent SDK that pairing fails on resume. When a tool call resumes a subagent, the task events carry that resuming call's `tool_use_id`, while the messages keep the `parent_tool_use_id` of the tool call that first started the subagent.

The fix is to match on `agent_id`, a field of `SDKAssistantMessage` available in Agent SDK v0.3.292 or later. It equals the `task_id` on the subagent's task events and stays unchanged across a resume, so Noor should compare each message's `agent_id` with each event's `task_id`.